**Q: The RAG folder in anthropics/claude-cookbooks is just a single notebook, right?**

No, there is more than the notebook. The folder `capabilities/retrieval_augmented_generation/`, home of the "Retrieval Augmented Generation with Claude" guide (RAG is short for Retrieval Augmented Generation), lists three items as its contents:

- `guide.ipynb` is the main tutorial notebook.
- `data/` holds the data files for examples and testing.
- `evaluation/` holds the evaluation scripts, which use Promptfoo.

The tutorial itself is in `guide.ipynb`, while the two directories supply its data and its evaluation scripts. Instructions for the evaluation are kept separately, in `evaluation/README.md`.